Does a customer with their own storage need two buckets for an Enterprise Frontier Safeguards workspace on Claude Platform? They don't. The company serving them registers the customer's bucket and names that same bucket twice in the Admin API request that creates the linked workspace. A Java or PHP program sets `safeguardsStorage` and `transcriptsStorage`, while a C# or Go program sets `SafeguardsStorage` and `TranscriptsStorage`. These correspond to the API fields `safeguards_storage` and `transcripts_storage`.